`agent_toolset_20260401` is the type identifier of the agent toolset in Managed Agents, a beta of the Claude API. A Create Agent request (`POST /v1/agents`) includes the toolset by listing it as an entry in the `tools` array. In Anthropic's example request, that entry holds its `type` and no other field.

```json
"tools": [
  {
    "type": "agent_toolset_20260401"
  }
]
```